# A Planning Conversation: Overnight Chart Descriptions with Claude Fable 5.1

Two engineers are scoping a job that turns thousands of chart screenshots into written summaries.

**Priya:** Can Claude Fable 5.1 read screenshots at all?

**Marcus:** Yes. It accepts text and images as input. What comes back is text only, so it can describe a chart but will not hand us an image.

**Priya:** Some charts cover the autumn of 2026. Will it know the background?

**Marcus:** Don't count on it. Its training data cutoff is June 2026, and so is its reliable knowledge cutoff, the date through which its knowledge is most extensive and reliable. We should put recent background in the prompt. There is room, because the context window is 1M tokens. On the current tokenizer, which arrived with Claude Opus 4.7, that is roughly 555k words or 2.5M Unicode characters. The 750k-word figure belongs to models before that tokenizer.

**Priya:** And the cost? I estimate 40 million input tokens and 4 million output tokens.

**Marcus:** At $10 per million input tokens and $50 per million output tokens, that is $400 plus $200, so $600. The Batch API takes 50% off both, which brings the job to $300.

**Priya:** If we batch, can we use the `output-300k-2026-03-24` beta header for the long annual summary?

**Marcus:** Not with this model. That header permits up to 300k output tokens on the Message Batches API for Claude Opus 5.5, Opus 5, Opus 4.8, Opus 4.7, Opus 4.6, Sonnet 5.5, Sonnet 5, Sonnet 4.6 and Haiku 5.5. Claude Fable 5.1 is absent from that list. Its stated maximum is 128K output tokens on the synchronous Messages API, so I would plan each summary to fit within 128K.